A backend developer at a ticketing company has a monitoring system that sends an automatic message to a web address whenever something breaks. He wants that message to set an investigation in motion without anyone having to open a laptop and type a request first.

An automatic message of this kind is a webhook, and the data it carries is the payload. Anthropic's webinar "Cooking with Claude: Building an SRE Incident Response Agent" covers this starting step for a site reliability engineering (SRE) agent built with Claude Managed Agents. In the agent shown there, a webhook kicks off the Claude Managed Agent with a single API call. The session, meaning the agent's run of work, is started from the webhook payload. "Start a session from a webhook payload" is one of the listed things that viewers learn.